# Client-side or server-side: does location predict a Claude tool's eligibility?

It is tempting to assume that tools running in your environment are always covered and tools run by Anthropic never are. The Messages API ratings for zero data retention (ZDR, both Legacy ZDR and the beta EFS ZDR on `api.anthropic.com`) and HIPAA readiness disprove that rule.

**Two client-side tools, two outcomes.** With the computer use tool (`computer` toolset or tool), screenshots and files are captured and stored in your environment rather than by Anthropic, and the tool is eligible for both ZDR and HIPAA readiness. The browser use tool (`browser` toolset) is client-side too and is ZDR eligible: Anthropic doesn't run the browser actions or keep page content beyond standard API handling. It falls outside HIPAA readiness, however, and requests that include it go through unblocked.

**Server-side work that leaves nothing behind.** Anthropic runs the tool search tool (`tool_search`), which searches the request's tool definitions in memory per call and stores nothing after the response. The advisor tool (`advisor`) delivers its output in the response with no later storage. Threshold compaction (`context_management`) happens server-side, and its results travel statelessly through the API response. Each is ZDR eligible and HIPAA ineligible.

**Work that persists.** Programmatic tool calling (`/v1/messages` with the `code_execution` tool) is built on code execution containers, whose data is retained up to 30 days. It qualifies for neither arrangement.

These ratings describe the Messages API. In Claude Managed Agents, no feature is eligible for Legacy ZDR or HIPAA readiness, apart from self-hosted Managed Agents under Legacy ZDR. A Legacy ZDR "Yes" also applies to a Covered Model, which otherwise needs 30-day retention, only for a qualifying organization.